**Q: The `retryRequest` helper in the Zoom plugin retries on any failed Zoom call, doesn't it?**

No, it retries only on HTTP 429, the rate-limit status, and rethrows every other error. The helper comes from the Zoom plugin's guide "Backend Automation with Server-to-Server OAuth" in anthropics/knowledge-work-plugins:

```javascript
const retryRequest = async (fn, retries = 3) => {
  for (let i = 0; i < retries; i++) {
    try {
      return await fn();
    } catch (error) {
      if (error.response?.status === 429) {
        // Rate limited - wait and retry
        await sleep(Math.pow(2, i) * 1000);
        continue;
      }
      throw error;
    }
  }
};
```

By default it tries up to 3 times. After a 429 it waits `Math.pow(2, i) * 1000` milliseconds, an exponential backoff in which the delay doubles with each attempt. The guide leaves rate limit details to the plugin's zoom-rest-api skill.